# Troubleshooting: Claude's Analysis Stops at the First Explanation

**Symptom.** A prompt asks Claude why a sales team's numbers dropped 30% last quarter. The reply builds on one obvious cause and leaves other possible causes unexamined.

**Likely cause.** The prompt names the question but gives no framework for working through it, so the breadth of the analysis is left to chance.

**Fix.** Add process steps, which are specific steps for the model to follow on the way to its answer. For the sales question, the steps should cover each angle that deserves attention:

```
Analyze why the sales team's numbers dropped 30% last quarter.

Steps:
1. Consider market conditions
2. Consider individual performance
3. Consider organizational changes
4. Consider customer feedback
```

**Why this works.** Steps make Claude think through a problem systematically. The same mechanism applies to creative work. For a short story about a hidden talent, a prompt can have Claude brainstorm 3 talents that would create dramatic tension, pick the most interesting one, outline a pivotal scene that reveals it, and then brainstorm 3 supporting character types that could increase the impact of the discovery.

**When to use this fix.** Quality guidelines, which are lists of qualities the output should have, serve most prompts well. Claude Academy's Claude with Amazon Bedrock course recommends considering process steps for hard troubleshooting problems, decision making, critical thinking, and any time Claude needs to be pushed toward a "wider" view.

**If results remain uneven.** Steps can be paired with quality guidelines. Either technique, or the two together, gives Claude a clear framework, which helps it return consistent, high-quality results.